# How to track your commitments with a Claude Tag follow-up sweep

Claude Tag is Claude working inside Slack. A channel whose only members are you and Claude, created like any other channel and joined with `/invite @Claude`, can keep track of things you promised to do and might otherwise forget. The setup has two parts: getting commitments into the channel, and scheduling Claude to review them.

**1. Log each commitment.** Whenever you agree to something in another channel, forward that message to your own channel. A short note describing what you promised works too.

**2. Add links where Claude can verify.** Some work lives in a place Claude can check through the connections an admin set for your channel. A pull request review you owe is an example. Include the link in those cases, so Claude has something to inspect before it treats the item as finished.

**3. Schedule the weekly sweep.** Paste this message in your channel:

```text
@Claude every Monday at 9am Pacific, read this channel and post one line per thing I said I'd do that isn't done yet, with how long it's been open. Check anything linked before calling it done. Keep listing each item until I mark it with a ✅.
```

Keep the timezone in the message, because schedules run in UTC.

**4. Close items as you finish them.** Every Monday, Claude posts the commitments in this channel that remain undone. React ✅ to one you have completed and it leaves the list. Anything you have not closed returns in the following Monday's post.